A Claude Code plugin can keep its configuration in a file that follows the pattern `.claude/plugin-name.local.md`, and a slash command can help users produce that file from their own preferences. Anthropic's claude-plugins-official repository on GitHub has a worked example of such a command, which writes `.claude/my-plugin.local.md` and uses `my-plugin` as a stand-in plugin name. The example belongs to the plugin-settings skill of the plugin-dev toolkit. Its heading is "Create Plugin Settings" and its file name is `create-settings-command.md`.